**Managing a Zoom event's speakers**

Putting a new speaker on a Zoom event takes a POST to `/zoom_events/events/{eventId}/speakers` (`createSpeaker`), and a GET to that path lists the speakers (`getSpeakers`). Work on one speaker moves to `/zoom_events/events/{eventId}/speakers/{speakerId}`, where `getSpeaker` uses GET, `updateSpeaker` uses PATCH and `deleteSpeaker` uses DELETE. Together these five calls form the whole Speakers tag in the Zoom plugin for Claude's reference for the Zoom Events API.